**Q: I tried `client.files.create` to send a file to Anthropic and it isn't there. What's the right name, and how do I see and remove files later?**

For files, the Anthropic TypeScript SDK names the method `upload`. It sends POST /v1/files and returns `FileMetadata`. Listing and removing are on the same `client.files` resource:

```
client.files.upload({ ...params }) -> FileMetadata             // POST /v1/files
client.files.list({ ...params }) -> FileMetadataPageCursor     // GET /v1/files
client.files.delete(fileID, { ...params }) -> DeletedFile      // DELETE /v1/files/{file_id}
```

`list` returns a `FileMetadataPageCursor` from a GET on the same /v1/files path that uploads use. `delete` needs the file's ID as its first argument and returns a `DeletedFile`.